Build variance is the spread in results that comes from regenerating an artifact without editing anything. It matters in a Claude cost-reduction search whenever the tuned artifact is itself a stochastic generation, such as a built index or wiki, and not a fixed prompt. The way to measure it is a no-change rebuild control: build the artifact again with nothing altered and compare the outcomes. That measurement has to exist before any edit to the artifact is judged.